**Q: Our HTTP timeout was sized for older Claude models. Safe to leave as is when Claude Fable 5 goes live?**

Revisit it first. On hard tasks at higher effort settings (effort trades off intelligence, latency, and cost), a single Claude Fable 5 request can run for many minutes, and an autonomous run can stretch to hours. Longer turns are among the largest shifts that teams encounter when adopting this model.

Three things should be adjusted before you migrate: client timeouts, streaming, and the progress indicators your users see. A timeout tuned for short replies could cut off a request that is still working, and a screen with no sign of progress can look frozen during a long turn.